"Enhanced clarity" was the label Anthropic gave to one key change in its Consumer Terms of Service update effective April 15, 2024. Under this change, Anthropic reorganized the terms and simplified them. The stated goal was to make the document easier to understand, and Anthropic said that it did the work with some help from Claude.